A small business owner with several prospects needs to know which one to contact first. One way to decide is to give each lead a priority score, measured against the owner's ideal customer profile (ICP), and sort from highest to lowest. Anthropic illustrates this approach with sample leads in the happy-path reference example for lead-triage, a skill in its Small Business plugin. The plugin lives in the GitHub repository anthropics/knowledge-work-plugins.